If an agent in Claude Managed Agents (beta) needs only to hand tasks to a fixed list of subagents and ask an advisor model for guidance, both multiagent types that the API accepts will do. If it must also define its own subagents or start workflow runs (programs that orchestrate many agents in the background), a `coordinator` agent can't, and the `multiagent` block needs the type `multiagent_20261001`. Amazon Bedrock offers neither that type nor advisor models.